Whenever a flash sale on pastries begins, a bakery's ordering bot should mention it in the next reply and then let it go. The developer's workaround sends one instruction to announce the sale and a second one later telling the bot to stop.

A turn-scoped system message replaces that pair. It is a mid-conversation system message that uses `clear_at`, and it requires this beta value:

```
mid-conversation-system-clear-at-2026-08-21
```

The feature is in beta on five platforms: the Claude API, Claude Platform on AWS, Amazon Bedrock, Google Cloud Vertex AI and Microsoft Foundry. On Bedrock and Vertex AI, the application passes that value as a beta. Model support matches mid-conversation system messages, so Claude Haiku 5.5 or Claude Sonnet 5.5 would work for the bakery, while Claude Sonnet 5 would not.